**Recipe: a shell gate for preserved-thinking regressions**

This recipe fails a build when a Claude API harness edits conversation history. It applies to models with preserved thinking, such as Sonnet 5.5+ and Claude Haiku 5.5, where an edit to `system`, `tools` or earlier messages invalidates the `thinking` blocks after it. The input is `captures/`, which holds one conversation per file, recorded on the target model.

```bash
PROBE=shared/preserved-thinking-migration/drop_block_probe.py

python3 $PROBE captures/ --dry-run
python3 $PROBE captures/ --yes --json probe.json
status=$?

case $status in
  0) echo "no break" ;;
  1) echo "a conversation was inconclusive" ;;
  2) echo "at least one conversation broke" ;;
esac
exit $status
```

The first command validates the capture and prints the plan without sending anything. The second replays it with `prefix_mismatch_behavior` set to "drop_block". The gate passes the status through unchanged, because the codes are not ranked by severity and any non-zero value should stop the build. If the job also runs `prefix_diff.py`, which compares consecutive requests, that script exits 1 on any mismatch or chain break.

Two variants help after a failure. `--yes --count-tokens --mode error` runs on the token-counting endpoint at no cost, and its 400s mark the breaks. `--yes --mode error` sets the behavior to "error" and yields the 400 text.

The `/v1/messages` replay spends real money each time it runs. The default `max_tokens` cap of 16 is enough, since the check is decided before any output token, but input is still billed. Estimate requests times input size at freshly fetched rates, and get approval before enabling the job.

Check the replayed-thinking count on every run. A slice that never replays a thinking block scores perfectly and proves nothing, and the probe warns when a conversation's maximum is zero.